To ask Claude for an agent configuration as bare JSON, a Claude Code plugin author first loads the agent-creation-system-prompt and then sends `Create an agent configuration based on this request: "[YOUR DESCRIPTION]"`, followed by `Return ONLY the JSON object, no other text.` The placeholder `[YOUR DESCRIPTION]` is swapped for the requirements of the agent being built. This message is the generation prompt, Step 2 of the AI-Assisted Agent Generation Template in the plugin-dev plugin.